**Python SDK, Claude Managed Agents: which methods read a thread's events, and does the session ID or the thread ID go first?**

The thread ID goes first, as the positional argument, and `session_id` follows as a keyword. That holds for both methods, which live under `client.beta` (Managed Agents is in beta). A session thread is where one agent of a multiagent session does its work.

`list` returns all past events, each with a `type` and a `processed_at`. `stream` is a context manager that delivers live events and doesn't replay earlier ones.

```python
# Past events
for event in client.beta.sessions.threads.events.list(
    thread.id,
    session_id=session.id,
):
    print(f"[{event.type}] {event.processed_at}")

# Live events
with client.beta.sessions.threads.events.stream(
    thread.id,
    session_id=session.id,
) as stream:
    for event in stream:
        print(event.type)
```